Ingrid leads sales operations at a furniture maker. For every quarterly review she opens last quarter's deck, deletes the content and reuses the shell, because that is how she keeps the company layout intact. Her budget workbooks get the same treatment.

A custom skill fits this job. Skills give Claude specialized knowledge and workflows, and those enabled in her Claude settings are available in the Microsoft 365 add-ins. When a skill is built with a specific Excel or PowerPoint template, Claude for Excel and Claude for PowerPoint can load that template exactly into the file that is currently open.

Ingrid builds the skill with her template, packages its folder as a ZIP file, and uploads it in Customize > Skills. In the add-in sidebar she then describes the task or types / and selects the skill.